**"Both" only makes sense with the first turn present**

The question "How about MUG-9? Can both share one order?" leans on an earlier one, "Will product MUG-7 sell out before a reorder lands?". A Claude API agent with thinking can take the two in sequence without extra machinery. Each response was stored whole during the first turn, so Claude's earlier reasoning travels with every later request. What makes this work in the Python SDK is a single list, created once and passed to each `client.messages.create` call:

```python
messages: list[MessageParam] = []
```

That shared `messages` list is reused for each user turn and never reset between them.